Priya's build service relays everything from an internal queue into a running agent, without sorting user prompts from other kinds of message. After she updated the Claude Agent SDK for TypeScript, some runs stop abruptly with a type error, while others print a warning and continue.

Both symptoms come from release 0.3.346. It changed prompt streams and `Query.streamInput()` to refuse control messages with a `TypeError`, and that error ends the `query()`. One kind of item is treated more mildly: `update_environment_variables` items are skipped, and the process emits a warning.

Priya needs to filter her queue so that control messages never reach the prompt stream or `streamInput()`. She should also stop sending `update_environment_variables` items there, since 0.3.346 skips them and they have no effect.